The `act` claim in a Claude Code self-hosted session token identifies who created the session. `act.sub` is the user's Anthropic user ID in the form `user:<id>`, and `act.email` is their email address when the creating surface recorded one. Sessions created by your organization's service identity have an `agent:` subject instead. Treat a session as user-created only when `act.sub` carries the `user:` prefix; don't decide by testing whether identity claims are absent. Self-hosted environments are in public beta on Team and Enterprise plans.